**MCP primitives and who controls them**

Tools, resources and prompts, the three primitives of the Model Context Protocol (MCP), differ in who controls each one, and that difference tells a developer when to use which.

- Tools are model-controlled.
- Resources are app-controlled.
- Prompts are user-controlled.

A developer building an MCP server for Claude can therefore match each capability to a primitive by identifying whether the model, the application or the user should control it.